**I used the MCP conversion helpers in Anthropic's Python SDK and expected the same in Rust. What are they called there?**

They have no Rust counterpart. The Anthropic Rust SDK doesn't include client-side MCP helpers, the functions that convert between Model Context Protocol (MCP) types and Claude API types. To use a remote MCP server's tools from Rust, set the `mcp_servers` API parameter. That parameter belongs to the MCP connector, a beta feature that connects to remote servers directly from the Messages API with no separate MCP client. Each request passes `mcp_servers` plus a matching `mcp_toolset` entry in `tools`. It suits servers that are accessible by URL when you only need tool support.